A principal engineer is supervising the port of an old plugin-heavy application. The dependency-parsing script has been patched twice, and the checkers keep finding the same kind of gap. He wants to know when the patching should end.

The Claude Code Migration Kit sets a limit in `prompts/01-dependency-map.md`. Claude is told to stop after three failed review rounds, a failed round being one where either skeptic reviewer turns up a confirmed missed or invented edge. It stops sooner if the same category keeps recurring. At that point Claude brings the human the misses themselves. The prompt's reasoning is that this pattern usually means the dependencies aren't statically discoverable, and what to do about that is the human's decision, "not another script patch." With one category already repeating, the engineer's case qualifies for the early stop.